**Opus 4.8 target, agentic tool with visible reasoning: what edits should I expect?**

*Terse version please. Agent app, sampling params set, users see the thinking.*

With Claude Opus 4.8 as the target, and equally with Claude Opus 4.7, the `claude-api` skill's `/claude-api migrate` subcommand does three things that affect you:

- It removes `temperature`, `top_p` and `top_k`, a breaking parameter change for these two models.
- It recommends `xhigh` as the `output_config.effort` starting point for coding and agentic use cases, which includes your app.
- It sets `thinking.display: "summarized"` to opt back into thinking summarization, a step it takes when reasoning is surfaced to users.

The third edit depends on that condition, and your app meets it because users see the reasoning.